**`workflow_run_id` on a new thread**

`workflow_run_id` is a field on the `session.thread_created` event in Claude Managed Agents (beta). It links the new thread to a dynamic workflow run, which the agent starts for work with many pieces, such as hundreds of documents. For a thread that belongs to a run, the value is that run's id. For every other thread, including a subagent that the coordinator delegates to directly, the value is `null`.